An accidental yes from the owner is the risk when a refund confirmation appears for a request that has already been declined. To avoid it, the confirmation is never shown in that situation, and the refund approval step is passed over whenever no money is going back to the customer. This rule comes from `deny-refund-request.md`, the refund-denial example for the ticket-deflector skill in Anthropic's Small Business plugin, where Step 7 is marked as skipped.